**Python snippet for polling outcome status on a Managed Agents session? No streaming, please.**

With the Claude Python SDK, retrieve the session again and loop over its `outcome_evaluations` attribute. Here `session` is a Claude Managed Agents (beta) session to which you already sent a `user.define_outcome` event, the event that gives the agent a task and a grading rubric:

```python
session = client.beta.sessions.retrieve(session.id)
for ev in session.outcome_evaluations:
    print(f"{ev.outcome_id}: {ev.result}")  # outc_01a...: satisfied
```

Every entry gives you an `outcome_id` and a `result`, so the loop prints lines like `outc_01a...: satisfied`. The SDK sets the `managed-agents-2026-04-01` beta header automatically on `client.beta.sessions.*` calls, which means the retrieve call needs no extra header from you.